**Anatomy lesson: schema and handler in TypeScript and C# runner tools**

Tools for the SDK tool runner, Anthropic's beta helper that executes tools when Claude calls them, pair a description of the input with code to execute. TypeScript's `betaTool()` names these `inputSchema` and `run`:

```typescript
const calculateSumTool = betaTool({
  name: "calculate_sum",
  description: "Add two numbers together",
  inputSchema: {
    type: "object",
    properties: { a: { type: "number" }, b: { type: "number" } },
    required: ["a", "b"]
  },
  run: async (input) => String(input.a + input.b)
});
```

The schema here does not act as a runtime check. Whatever `input` Claude generates reaches `run` unvalidated, so `run` is the place for any validation the tool needs.

C# splits a tool the same way inside a `BetaRunnableTool`. `Definition` supplies the JSON schema, and `Run` is a delegate invoked on each call from Claude. For a weather tool with a `location` input, the delegate looks like this:

```csharp
Run = (toolUse, _) =>
{
    var location = toolUse.Input["location"].GetString();
    return Task.FromResult<BetaToolResultBlockParamContent>(
        $"Weather in {location}: 20°C, sunny"
    );
},
```

Both handlers produce a string, and a returned string is delivered as one text content block. Structured values need encoding first. That is why the TypeScript sum passes through `String()`, and why an object would go through `JSON.stringify({ temperature: "20°C", condition: "Sunny" })`, or `json.dumps({"temperature": "20°C", "condition": "Sunny"})` in Python. Where the SDK's tool signature allows content blocks, a handler can return text, image, or document blocks instead, giving Claude a multimodal result.